**Reading or removing a single Grafana dashboard**

A dashboard's folder, permissions and version are reported under `.meta` when Grafana returns the dashboard, while its complete JSON definition sits under `.dashboard`. One path, keyed by the dashboard's UID, serves both reading and removal: the `GET` method retrieves the dashboard and the `DELETE` method deletes it. That path is `/api/dashboards/uid/{uid}`, as recorded in the endpoint reference of the grafana-api skill in Anthropic's claude-tag-plugins repository.